Wiring diagrams aside, most of a smart-home installer's paperwork is plain configuration files, and its developer lets Claude edit them. Easy jobs go to Claude Sonnet 4.6 and tricky ones to Claude Opus 5.6. Her job estimator adds one flat allowance for file editing, and it keeps coming up short on the Opus jobs.

The text editor tool, `text_editor_20250728`, needs a different number of additional input tokens depending on the model. It adds 745 tokens on Claude 4.6 and earlier models, which covers Claude Sonnet 4.6. It adds 974 tokens on Claude 4.7 and later models, including Claude Opus 5.6, and on Claude Mythos Preview. Both amounts come on top of the request's base tokens. Her estimator should look up the allowance by model, so that Opus 5.6 requests carry 229 more tokens for this tool.